**A sideloaded Claude Office add-in does not show up yet**

Insert → My Add-ins is where a sideloaded Claude Office add-in should be listed, and on Windows it is also on the Home tab / Shared Folder group. It gets there only once Office has re-read the registry or rescanned the manifest folder, which an app still running in the background will not do. Lingering processes can be checked in Task Manager on Windows or ended with `pkill -f "Microsoft Excel"` on macOS. The step that Anthropic's claude-for-msft-365-install debug command prescribes is to fully quit and reopen Excel, Word or PowerPoint.